A beekeeper who codes on weekends has a Python script that chats with Claude about hive care. A hosted hive-sensor service offers tools, and he wants the shortest request that lets Claude use every one of them.

The MCP connector (beta) handles remote Model Context Protocol (MCP) servers from the Messages API. In the Python SDK the call is `client.beta.messages.create`, with `mcp_servers`, `tools` and `betas` added beside the usual `model`, `max_tokens` and `messages`:

```python
client = anthropic.Anthropic()

response = client.beta.messages.create(
    model="claude-opus-5-6",
    max_tokens=1000,
    messages=[{"role": "user", "content": "What tools do you have available?"}],
    mcp_servers=[
        {
            "type": "url",
            "url": "https://example-server.modelcontextprotocol.io/sse",
            "name": "example-mcp",
            "authorization_token": "YOUR_TOKEN",
        }
    ],
    tools=[{"type": "mcp_toolset", "mcp_server_name": "example-mcp"}],
    betas=["mcp-client-2025-11-20"],
)

print(response)
```

He swaps in the sensor service's URL and token. Because the toolset has only `type` and `mcp_server_name`, all of the server's tools are enabled with default configuration.